Some customers of a platform that offers Enterprise Frontier Safeguards (EFS) on Claude Platform review cases from a bucket of their own. For a case reviewed that way, responding belongs to the customer, so a platform whose attempted response fails should step back and let them handle it. The failure in question is a 403 error on responding to a Safety Case.